An integration that still runs an older Claude computer use tool should not be estimated with the roughly 4,500-token overhead of `computer_toolset_20260801`. It has figures of its own: a system prompt addition of 466–499 tokens and about 735 input tokens per tool definition. The per-definition number was measured with `computer_20250124`. Both figures are listed for the two earlier versions, `computer_20251124` and `computer_20250124`, and for those versions only.